To separate machine traffic from people, the founder of a pet-adoption listing site considered inventing a fake employee with a mailbox and password, just so the bio-writing job would have a name in the Anthropic organization.

A service account (`svac_...`) covers this need directly. It is a named, non-human identity that lives at the organization level and has no email, no password and no Claude Console login. It is the principal that either kind of credential acts as: a service account key, or a federated token from Workload Identity Federation, which exchanges an identity provider's signed JWT for a short-lived Anthropic token.

A workspace API key *is* a credential, whereas a service account *has* credentials. Because the bio-writing job authenticates as a named service account, the founder can more easily audit which workloads acted as which service account.